`memver_`, `mem_` and `memstore_` are the ID prefixes that distinguish three kinds of object in responses from List Memory Versions, a beta Claude API endpoint on Amazon Bedrock. `memver_` marks a memory version, `mem_` marks the memory that the version belongs to, and `memstore_` marks the memory store:

```json
"id": "memver_011CZkZBJq5dWxk9fVLNcPht",
"memory_id": "mem_011CZkZ9X2dpNyB6YbtxvB6e",
"memory_store_id": "memstore_01Wf3kQ8tZxB2mVr7HcJ4aNd"
```

Each prefix appears in its own field of the memory version object, as these lines show.